**Publishing an artifact from a path that names a network host**

Two kinds of path make Claude Code stop an artifact publish because they point at another machine. One is a Windows path of the form `\\server\share`, unless it falls under a mapped network drive that you supplied with `--add-dir` when Claude Code started. The other is a macOS or Linux automount path, for example `/net/<host>/page.html`. In both cases Claude gets a refusal back in the Artifact tool result: `Not published: that file is on a network share. Publish a file from this session's folders instead.`